**Saving a full conversation during hill-climbing**

Improving a Claude-powered app by hill-climbing on an eval (`/claude-api hillclimb`) depends on reading real transcripts, so every conversation is saved word for word. The format is a JSON list of turns. Each turn has `role` and `content` and may add `thinking` or `name`. Five roles exist: `system`, `user` and `assistant`, plus `tool_call` and `tool_result` for tool activity. One such list is written per case and repetition, in a file named `traces/<id>_rep<k>.json`, with the case id and rep number filled in.